When a school district's bus-delay notifier fails to reach Claude, its developer can't tell whether the application code or the SPIRE identity setup is to blame, since both went in on the same day.

For SPIFFE workloads using Workload Identity Federation with the Claude API, the recommended order keeps the two apart. First, before integrating the Anthropic SDK, fetch a JWT-SVID (the signed token carrying the workload's SPIFFE ID) straight from SPIRE Agent with `spire-agent api fetch jwt`. Decode it and confirm that its claims match what the federation rule expects; the federation rule is the Anthropic setting that maps tokens to a service account. Only then run the SDK sample that sends a message to Claude. A successful token exchange returns an `access_token` starting with `sk-ant-oat01-`, which is the sign that federation works.